**Reading a long memory file in pieces**

A saved knowledge file such as `/memories/notes.txt` may become longer than you want to return in a single tool result. Your application can send back only a limited number of characters and leave Claude to request the remaining parts afterward. The limit is something you apply in the handler for the `view` command, and the paging is done by Claude with `view_range`. Both belong to the memory tool on the Claude API, where your code runs each file operation.